**Sending generated data to Claude as a file, straight from a `Uint8Array`**

*My code builds the content at runtime. Writing it to disk just to read it back seems silly. Does `@anthropic-ai/sdk` have something for this?*

It does: the `toFile` helper, a named export of the Anthropic TypeScript SDK. Give it three things, the data, a file name and an options object with the content `type`, then pass the awaited result to `client.files.upload()`.

```typescript
import Anthropic, { toFile } from "@anthropic-ai/sdk";

const client = new Anthropic();

await client.files.upload({
  file: await toFile(new Uint8Array([0, 1, 2]), "file", { type: "text/plain" })
});
```

A `Buffer`, such as `Buffer.from("my bytes")`, works the same way in the first argument. Set `type` deliberately, because the SDK sends an upload that has no type as `application/octet-stream`.